First a cleaned dataset, then a written analysis: a city transit consultancy runs both deliverables one after the other in the same agent session, and its log viewer mixes their review records together.

Each deliverable is an outcome in Claude Managed Agents (beta, `managed-agents-2026-04-01`), a task graded against a rubric. All three grading events, `span.outcome_evaluation_start`, `span.outcome_evaluation_ongoing` and `span.outcome_evaluation_end`, carry `outcome_id` (such as `outc_01a...`), which makes it the right field to group on.

```python
by_outcome = {}

def record(event: dict):
    by_outcome.setdefault(event["outcome_id"], []).append(event)
```

That Python snippet groups parsed events. The end event has a second identifier, `outcome_evaluation_start_id`. Normally it holds an event ID such as `sevt_01def...`. It is an empty string when a `user.interrupt` arrived before evaluation started, so test it before looking anything up with it.